Users of a migrated agent might report that its running commentary has thinned out. If the agent ran on Claude Sonnet 5, Sonnet 4.6, Sonnet 4.5, Sonnet 4, Haiku 5.5 or Haiku 4.5, that commentary reached the screen through Messages API `text` blocks. If it ran on Claude Sonnet 5.5, the interface may have relied on `between_tools` thinking. Either way it disappears on Claude Sonnet 5.6, where anything longer than a sentence or two travels in a `thinking` block that is empty of text by default. The missing commentary is called progress updates, and the thinking `display` setting restores its text.